**Q: MCP tunnel limit: counted per workspace or per org?**

Per organization. On Claude Platform, where MCP tunnels are in research preview, an organization can have up to 10 active tunnels in total. The confusion usually comes from scoping, because each individual tunnel is workspace-scoped. A new tunnel belongs to whichever workspace is selected in the Claude Console when you create it, so check the workspace picker in the sidebar before you click **New tunnel**. The two rules combine: six active tunnels in one workspace and four in another already use up the organization's 10.